**When is a Skill the right tool in Claude?**

Choose a Skill when you have a repeatable workflow, a multi-step task or a methodology that must stay consistent. A Skill is a folder of instructions, scripts and resources that Claude loads dynamically, and it encodes how a task should be executed, including the steps and their order. A quarterly variance analysis methodology or a brand voice review process fits well, since you want Claude to work the same way on every run. Long-term context and reference materials are better kept in a Claude project. Skills are available on all plans with Code execution and file creation enabled. Because Skills can include executable code, install custom ones only from trusted sources.